**Q: I've built my scheduler to wait for the top of each minute, when the Claude API rate limit counter resets. Is that the right moment?**

There is no such moment, because Claude API rate limits don't reset at fixed intervals. The API uses the token bucket algorithm. Picture a bucket of capacity: your usage drains it, and it refills continuously until it reaches your maximum limit.

Two things follow for your scheduler. Capacity comes back gradually, so the start of a clock minute has no special status. Replenishment also stops at the maximum, so staying idle doesn't build up capacity beyond your limit. Pacing requests steadily matches this design better than holding them for a reset, particularly since short bursts can trigger rate limit errors.